Holding an `org:admin` OAuth access token does not guarantee that you can archive every workload identity federation rule through the Claude API. The token covers rules set to `workspace:developer` or `workspace:inference`, and a Console session may be needed for the rest. The value to check before calling the beta Archive Federation Rule endpoint is the rule's own `oauth_scope` field, which is separate from the scope of the caller's token.